**One tool use, read from its own span**

Examining a single tool use in a Claude Managed Agents session doesn't require searching through the whole turn's messages. Each side of the exchange is on the tool span, provided that the OpenTelemetry content mode is Full content and not the default, Metadata only. What the tool returned is in `anthropic.tool_result.content`, and what it was called with is in `gen_ai.tool.call.arguments`.